A finance dashboard's assistant asks for a stock price, a news search and an earnings lookup, all in one Claude API response. The developer expected a quick answer, but the wait equals the three tool times added together. The code turns out to run the tools in a loop, one after another.

When Claude calls several independent tools in one response, this is parallel tool use. The latency saving appears only if the application meets two conditions. It must execute those calls concurrently, and it must return every result in a single user message, placed before any text.

The fix is to start all three tools together, collect their results, and send one user message containing the three results first. Any text the application adds to that message goes after them.